**Code review: system prompt for an app-building assistant on Claude Opus 5**

The pull request adds a system prompt for an assistant that runs on Claude Opus 5 through the Claude API. It writes code for LLM-powered apps, and the team wants those generated apps to call Claude Opus 5.6. The submitted prompt:

```text
You help developers build apps that call an LLM. Use the newest Claude model in code.
```

**Comment 1: supply the model string.** "The newest Claude model" gives the assistant no exact identifier to write. When generated code has to specify a model, the prompt should contain both the model's name and its model ID, the string passed as `model` in a request:

```text
When an LLM is needed, please default to Claude Opus 5.6 unless the user requests
otherwise. The exact model string for Claude Opus 5.6 is claude-opus-5-6.
```

**Comment 2: state the assistant's own identity.** This is a separate matter from the model used in generated code. For correct self-identification, name the model that actually serves the assistant:

```text
The assistant is Claude, created by Anthropic. The current model is Claude Opus 5.
```

**Comment 3: effort will not reliably fix length.** The description says answers ran long, so the effort setting was lowered. Claude's latest models are in general less verbose, more direct and more conversational than their predecessors, but Claude Opus 5 departs from that pattern: its default user-facing responses can run long, and reducing effort doesn't dependably shorten them. Please add an explicit conciseness instruction, for example:

```text
Keep your responses concise.
```

Requesting changes on all three points.